**Worked example: catching linked billing refusals in the Anthropic C# SDK**

A C# service sends `/v1/messages` requests billed to customers through linked billing, a Claude Platform OAuth feature in beta. It needs the error code of each refusal.

```csharp
try
{
    // send the /v1/messages request
}
catch (AnthropicPaymentRequiredException e)   // 402
{
    var code = e.ErrorCode;
}
catch (AnthropicForbiddenException e)         // 403
{
    var code = e.ErrorCode;
}
```

Catching the class is only the first step: each class covers every error with its status. `ErrorCode` narrows it. On the wire, that code sits at `error.details.error_code`, as in `{"type": "error", "error": {"type": "billing_error", "message": "...", "details": {"error_code": "linked_organization_spend_limit_reached"}}}`.

Two cases fall outside these blocks:

- **`401` and `503`.** In linked billing they have no error code. Match them on the status and `error.type`.
- **Streaming.** `linked_organization_billing_unavailable` can appear inside a streamed reply as well as with an HTTP error status.

The same logic in other Anthropic SDKs uses these names:

| SDK | `402` class | `403` class | Code accessor |
| --- | --- | --- | --- |
| Base names | `PaymentRequiredError` | `PermissionDeniedError` | `error_code` |
| TypeScript | `PaymentRequiredError` | `PermissionDeniedError` | `errorCode` |
| Ruby | `Anthropic::Errors::PaymentRequiredError` | `Anthropic::Errors::PermissionDeniedError` | `error_code` |
| Java | `PaymentRequiredException` | `PermissionDeniedException` | `errorCode()` |
| PHP | `PaymentRequiredException` | `PermissionDeniedException` | `getErrorCode()` |
| Go | `*anthropic.Error` | `*anthropic.Error` | `ErrorCode()` |

Go can't use one branch per class, since a single type serves every status. A Go handler checks `StatusCode` and then calls `ErrorCode()`.